**Counting tokens on the Claude API with context editing on: `input_tokens` is the raw size before clearing, right?**

It's the reverse. When a token counting request includes context management (beta header `context-management-2025-06-27`), `input_tokens` is the final count after the edits. The size before anything was cleared is in `context_management.original_input_tokens`. A response might read:

```json
{
  "input_tokens": 25000,
  "context_management": {
    "original_input_tokens": 70000
  }
}
```

Here a 70,000-token prompt shrinks to 25,000, which saves 45,000 tokens. In Python, with `response` returned by `client.beta.messages.count_tokens`, subtract the edited count from the original one:

```python
savings = response.context_management.original_input_tokens - response.input_tokens
print(f"Savings: {savings} tokens")
```